Knowing that every reported issue would be picked up and carried toward a fix led people at Carvana to raise far more issues than they had before, according to Anthropic's case study of the online car retailer. The case study presents this as a change that shows up beyond its two headline numbers on alert volume and time to an answer. What picked up those issues was Claude Tag, a Slack-based AI agent.